**I assumed these debate simulators were basically a script with canned rebuttals. Won't I just see the same lines whatever I argue?**

That assumption doesn't hold for a debate simulator artifact that uses Claude. An artifact is an interactive tool Claude creates, and some artifacts call on Claude while you use them. A simulator of that kind produces its counterarguments on demand and in real time, so they adapt to the specific position you take. They are not pre-written responses. One condition applies: the first time the artifact uses Claude, you see a request, and allowing it is what gives the tool access to Claude's reasoning.